Lydia Hallie's article "Maximizing the value of your Claude Code sessions" reduces a session's cost model to three quantities: how many tokens end up in the context, how many turns they stay there, and how many contexts are running at the same time. The reasoning is that nothing is sent just once in Claude Code. A file Claude read or the output of a command goes out again on every later turn for the rest of the session. Those re-sends come from the prompt cache and are cheap, but not free, and they occupy room in the context.